Semrush, a plugin in the Claude marketplace, names its intended users at the end of its description: "Built for SEO analysts, content strategists, marketers, and growth teams." SEO stands for search engine optimization. The plugin can be added to Claude and covers work such as keyword research, competitor analysis, traffic and market analytics, and backlink analysis.